A ski resort's booking assistant is moving from the Claude API to Microsoft Foundry, and the developer searches for a switch that controls whether replies can be halted mid-stream, hoping to delete the handling code.

Streaming refusals, in which a safety classifier stops a response as it streams, are always on. For the Messages API they are available with all models on each of these platforms:

- Claude API
- Claude Platform on AWS
- Amazon Bedrock
- Amazon Bedrock (bedrock-runtime)
- Claude Models on Google Cloud (Anthropic managed)
- Claude Models on Google Cloud (Google managed)
- Microsoft Foundry

The check for `stop_reason` `"refusal"` therefore stays in place after the move. In Managed Agents, streaming refusals are also always on, with beta status for all models on the Claude API and Claude Platform on AWS.